**What volumes and containers can a SandboxTemplate have in `cma-dispatcher` direct mode? I was going to use a hostPath cache.**

Drop the hostPath: the preflight for the direct path (`-claim-mode direct`, where `cma-dispatcher` creates each CMA session's Sandbox from the template) rejects it. Every volume must be an emptyDir, configMap, secret or persistentVolumeClaim volume, or a projected volume with a configMap or secret source. No volume may project a service-account token, ClusterTrustBundle or PodCertificate.

The template needs both a `fetch` and a `worker` container. The pod must leave `shareProcessNamespace` unset or false and set `automountServiceAccountToken: false`. Every container, init containers included, needs both a cpu limit and a memory limit.